# How to prepare photographed documents for Claude vision on the Messages API

These steps help Claude Opus 5.6 (`claude-opus-5-6`) read text from photos of receipts, forms or signs.

**1. Choose a supported format.** Claude accepts JPEG, PNG, GIF and WebP. Each image travels in an `image` content block. The block can embed base64 data or, with the `url` source type, point to a hosted image. Amazon Bedrock and Claude Models on Google Cloud (Google managed) take base64 only.

**2. Check sharpness.** Avoid blurry or pixelated shots, and confirm that important text is legible and not too small. Do not cut away key visual context just to make the lettering bigger.

**3. Control the size.** An image that is too large might be resized, and small print can suffer. Pre-resize it, crop it, or do both. If you prefer a failure to a resize, set `"oversized_image": "error"` through the image block's `transformations` field.

**4. Compress with care.** JPEG or lossy WebP shrinks the request and can lower latency. The price is artifacts, which can hurt performance, particularly after several compression passes. Heavy JPEG compression can leave text hard to read, so open the exact file you send and look at it.

**5. Send the image before the question**, as in this Python SDK call:

```python
import base64
import anthropic

with open("receipt.jpg", "rb") as f:
    data = base64.b64encode(f.read()).decode("utf-8")

client = anthropic.Anthropic()
message = client.messages.create(
    model="claude-opus-5-6",
    max_tokens=1024,
    messages=[
        {
            "role": "user",
            "content": [
                {
                    "type": "image",
                    "source": {
                        "type": "base64",
                        "media_type": "image/jpeg",
                        "data": data,
                    },
                },
                {"type": "text", "text": "List each item and its price."},
            ],
        }
    ],
)
print(message)
```